An operations lead set up a new scheduled task to tidy weekly reports and expected a string of approval requests. Few arrived. An older task, whose mode she had chosen herself, behaved just as before.

Her company's third-party (3P) deployment sets `autoModeEnabled` to `true`, and Claude Desktop v19.56994.1 (2026-12-22) changed where Auto mode starts under that setting. New scheduled tasks, and projects with a main chat, now start in Auto mode. In that mode, a safety check decides on most actions in place of a person, which is why she was rarely asked.

Projects and tasks keep a mode that a person picked, so her older task was untouched. If she wants a different mode for the new task, she picks it, and the task keeps that choice.